**Inviting a user to an organization by email**

Bringing someone into an organization through the Claude API starts with an email invitation, made by sending `POST` to `/v1/organizations/invites`. That operation is Create Invite. Pending invites count toward the member limit that Anthropic sets for the organization. To review the organization's invites, call the same path with `GET`, which is the List Invites operation:

```
GET /v1/organizations/invites
```